Every semester, Aiko, a teaching assistant, opens a Zoom chat channel for each lab section, invites students, and clears out last term's channels by hand. She would like a script to do it under her own account.

The classic OAuth scope `chat_channel:write`, described as "View and manage current user's team chat channels", is the permission that fits. The Zoom plugin in Anthropic's knowledge-work-plugins repository lists APIs under it for creating, updating, deleting, batch deleting, joining and leaving channels. It covers inviting and removing members, including batch removal, promoting members to administrators, and batch demoting administrators. Channel mention groups can be created, updated and deleted, and their members added or removed.

Aiko's script would call Create a channel and Invite channel members at the start of term, then Batch delete channels for the old sections.